**Which files does `ant auth login` write?**

Up to two, both named after the profile, which is the name that Anthropic's `ant` CLI stores a sign-in under. Every sign-in writes its credentials to `credentials/<profile>.json`. If it's the first sign-in for that profile, the CLI also creates `configs/<profile>.json`.

For example, suppose you run this and no `work` profile exists yet:

```bash
ant auth login --profile work
```

You end up with `credentials/work.json` and `configs/work.json`. Running the same command later writes `credentials/work.json` again. The credentials are kept under `$ANTHROPIC_CONFIG_DIR`, which has an OS-specific default.